**Checking progress and tracked time in Zoho Projects**

Someone who wants an AI assistant to report how a project is progressing, find its tasks and milestones, pull up project data or read time-tracking information is asking for lookups in Zoho Projects. A listing in the Claude marketplace says that one MCP (Model Context Protocol) connector can do all four of these things. That connector is the Zoho Projects MCP connector.